**Q: I'm modeling `opt_decision` from the compliance activities as a boolean, true for opted in. Any problem with that?**

A boolean loses one of the possible values. In the Claude Compliance API activity feed (`GET /v1/compliance/activities`), `opt_decision` is a string with three allowed values: `"opt_in"`, `"opt_out"` and `"unspecified"`. Model it as a three-value enum so that `"unspecified"` stays distinct from `"opt_out"`.

The field appears on two activity types. On `platform_clearance_workspace_grant_request_set` it says whether a workspace is opted in or out of a clearance grant. On `platform_clearance_workspace_program_request_set` it says the same about a clearance program. The value set is identical on both, so one enum can serve the two activity types in your parser.